Group trips involve gathering opinions from companions and revising the plan afterward. An itinerary made with Claude supports this, because Claude's output comes as shareable artifacts and as files that open in workspaces like Google Drive. Once the feedback is in, the organizer can adjust the file by hand or go back to the original Claude conversation to request more research or further changes.